**My pull request to an MCP SDK got closed without a review. I figured all the MCP repos work the same way. What did I miss?**

They don't share one set of rules. Every Model Context Protocol (MCP) SDK or tool repository sets its own, and some close pull requests that have no assigned issue, which may be what happened to yours.

Read the repository's contributing guide before you submit anything. If it requires assignment, ask to be assigned to the issue you intend to fix. Where a repository has no guide, ask in its channel, for example `#python-sdk-dev`. Bear in mind too that Inspector and the reference servers accept issues only.